**Is there a config field for routing rules in Claude Managed Agents, like "send tests to agent B, three reviewers at once"?**

Those rules go in the coordinator's `system` prompt. In multiagent sessions (beta) the coordinator receives delegation tools automatically and decides when to use them, so you steer it in prose. Cover five points: what goes to whom, how many subagents run at once, what it keeps, what is too small to delegate, and which tasks start a dynamic workflow run (meant for work with many pieces). In Python:

```python
system=(
    "Send changed paths to three Concurrency reviewers in parallel and "
    "test work to Test writer. Fix typos yourself; they are too small to delegate. "
    "When a change touches more files than three reviewers can cover, "
    "start a workflow run. Keep design decisions and the final summary."
)
```